A city transit advocate is drafting a Mastodon post with a photo of a crowded bus stop and a bar chart of ridership. She wants people using screen readers to get the same information, and she does not want a description that mentions things the pictures don't show.

The `mastodon-media-alt-text` skill fits this job. It is part of Mastodon Posts Skills - Automations.app, a Claude marketplace plugin made by Automations.app. Alt text is a written description attached to an image. The listing describes the skill as writing accurate image descriptions, accessible chart summaries and media notes for Mastodon drafts, so her photo calls for an image description and her ridership chart calls for a chart summary. While writing, the skill avoids three things: sensitive details, accessibility omissions and invented visual content. The last of these matches her concern about made-up details.